# Vocabulary for Claude Managed Agents

Four terms come up whenever a developer sets up Claude Managed Agents. The first two name what the developer supplies, the third names what happens at run time, and the fourth is an option for where tools execute.

**Agent config.** One of the two configurations a developer has to provide. It answers the question "what is this agent?" by holding four things: the tools, the skills, the model and the system prompt. An agent config is versioned, and it is reusable, so it does not have to be written again for each run.

**Environment config.** The second required configuration. It answers "where does the agent work?" by defining the sandbox. It is kept apart from the agent config, and several different agents can use the same one.

**Session.** The name for a single run of an agent. An agent that is started on Monday and started again on Tuesday has had two sessions.

**`self_hosted` environment.** A kind of environment that changes where tools execute. Ordinarily Anthropic provisions a sandboxed container for the tools. With `self_hosted`, they execute on a worker that belongs to the developer.

One sentence can use all four terms correctly: "We edited the system prompt in the *agent config*, kept the *environment config* that our other agent also uses, and started a *session*; because that environment is `self_hosted`, the tools ran on our own worker."

A quick way to sort any setting is to ask what it describes. Model, prompt, skills and tools describe the agent. The sandbox is described by the environment.